A corporate development manager inherits a forecast in which margins drift in a way the business never has. He suspects the yearly cash figures and wants to know where such forecasts usually go wrong.

Anthropic's anthropics/financial-services repository includes the dcf-model skill for discounted cash flow valuation, and it lists five common cash flow projection errors:

- Operating expenses based on gross profit instead of revenue.
- D&A (depreciation and amortization) and CapEx (capital expenditure) percentages misaligned with the business model.
- Working capital changes not properly calculated.
- Tax rates inconsistent between years.
- Errors in NOPAT, net operating profit after tax.

The first fits his symptom, since the skill says expenses scale with revenue and that basing them on gross profit produces unrealistic margin progression. Its example for sales and marketing expense:

```
S&M: =E33*0.15    // E33 = Gross Profit (WRONG)
S&M: =E29*0.15    // E29 = Revenue (CORRECT)
```